**Q: I'm new to this and just set up Claude Fable 5.1. I assumed the thinking feature is off until I switch it on. Is that how it works?**

A: No, not on this model. Anthropic's changelog lists "always-on adaptive thinking" for Claude Fable 5.1, so thinking is active without you enabling it. Claude Mythos 5.1, the model released alongside it for Project Glasswing participants, has always-on adaptive thinking too.

A related rule concerns thinking blocks, the pieces of output that hold a model's thinking. With Fable 5.1 and Mythos 5.1, a thinking block can be sent back only to the model that produced it or to a newer one. That restriction matters if your application passes one conversation between several Claude models.